Rulings on board game disputes are the specialty of a Java chat bot that runs on Claude Opus 5.6. For tangled rule interactions its maintainer wants deeper reasoning, and his old habit is to raise a token allowance for thinking.

On Claude Opus 5.6, Claude Sonnet 5.6 and Claude Opus 5.5 that habit fails, because a thinking budget returns a 400. Thinking is always on for these models, and its depth is controlled with the Claude API's effort parameter, which the Java SDK sets inside `OutputConfig`. A request with no effort setting runs at `medium` on these three models. Claude Opus 5 differs: its default is `high`. To get `high` on Opus 5.6, the bot states it:

```java
MessageCreateParams params = MessageCreateParams.builder()
    .model("claude-opus-5-6")
    .maxTokens(16000L)
    .outputConfig(OutputConfig.builder()
        .effort(OutputConfig.Effort.HIGH)
        .build())
    .addUserMessage("Two cards trigger on the same turn. Which resolves first?")
    .build();
```